**Q: Checking my understanding of the Zoom Windows Meeting SDK: after breakout rooms have started, placing a latecomer goes through the Admin interface rather than the Creator's assign call. Is that right?**

Yes. The Creator's `AssignUserToBO` is for preassigning users before rooms start. For rooms that are already running, the Admin role's `IBOAdmin` interface has two calls. `AssignNewUserToRunningBO(userId, roomId)` places a new user in a running room, which covers your latecomer. `SwitchAssignedUserToRunningBO(userId, newRoomId)` moves a user who already has an assignment to another room. The Zoom plugin in Anthropic's knowledge-work-plugins repository wraps each call in a helper in its breakout rooms example, passes the IDs as `const zchar_t*`, and reads the returned bool for success.

```cpp
// New user, running room
bool success = admin->AssignNewUserToRunningBO(userId, roomId);
```

```cpp
// Already-assigned user, different room
bool success = admin->SwitchAssignedUserToRunningBO(userId, newRoomId);
```